**Q: Just confirming before we connect Pine Labs Payments Assistant: Claude can look up refunds but can't actually issue one, correct?**

Correct. The plugin's Claude marketplace listing states: "No tool in this connector can move funds, issue refunds, or modify your account." The payments, settlement, subscription and reporting tools of Pine Labs Payments Assistant are read-only, which means they retrieve your data and explain it. You can ask Claude to pull orders and refunds over a date range, check a settlement's status or review subscriptions, and those requests only read from your Pine Labs merchant account. Issuing a refund is outside what the connector's tools can do.